**Q: Which metrics and comparisons does Anthropic's earnings-analysis skill expect in an earnings update?**

The content checklist in the skill's best-practices guide, part of the earnings-reviewer plugin in the GitHub repository anthropics/financial-services, asks for analysis of each key metric, such as revenue, earnings per share (EPS) and margins. All key metrics are discussed with year-over-year (YoY) comparisons. Quarter-over-quarter (QoQ) comparisons are included only where relevant. The checklist also calls for breakdowns by segment, geography or product, and for analysis of operating metrics, for which it gives customers, average revenue per user (ARPU) and units as examples.